A connection in Claude Platform OAuth (beta) is the record of a link to your app, and its ID starts with `ocon_`. There are two kinds. A customer's connection ties the customer's Claude organization, their organization account with Anthropic, to one of your user profiles, which are records that stand for your customers. A sign-in connection ties a person's Claude account to your app.